**How to connect ClickFunnels to Claude**

These steps cover setting up the ClickFunnels connector, which gives Claude access to business data held in a ClickFunnels account.

1. **Check your account role.** Connecting requires a ClickFunnels account with team admin access.

2. **Add the connector.** The ClickFunnels page in the Claude marketplace has an "Add to Claude" button.

3. **Authorize through OAuth.** The connection is made via OAuth. According to the connector's listing, no passwords or API keys are shared with Claude.

4. **Choose workspaces.** While connecting, you select exactly which ClickFunnels workspaces Claude can access. The listing states that Claude can never reach a workspace that you did not authorize.

5. **Grant permissions by category.** Read/write permissions are granted per category. The listing says that access is scoped to these grants on every request.

Once the connection exists, you can work with your data conversationally. Reading is one part of that work, and writing is the other: whenever Claude performs a write action, it does so through the ClickFunnels V2 API, using your permissions. The workspace selection and the per-category grants from steps 4 and 5 therefore continue to matter after setup, since they define the scope of each later request.